On construction sites, foremen upload photos' captions, delivery notes and voice-memo transcripts to a tool that has Claude write the daily report. The developer wants foremen to get reports and nothing else, and asks what controls who can tell Claude what to do.

For a non-promptable offering, one whose product enforces limits on what end customers send or see, Anthropic names two guardrails that limit instructions. The first is writing every instruction yourself: foremen can't alter the system prompt, pick Claude's tools, or add "custom instructions," not even optionally. The second is protecting against hidden instructions, which can ride inside files, transcripts, and web pages. For that one, the developer follows Anthropic's guidance on indirect prompt injection and connects just the tools and data the report needs. Both apply to this tool: one covers its settings, and the other covers the uploads.